A systems administrator at an engineering consultancy updated everyone's Claude Desktop, which runs through a provider the firm configured. An engineer now reports that he still can't get the presentations or wireframes he read about.

The likely cause is a setting. Design and Slides, announced in beta on November 19, 2026 for Claude Desktop with a third-party provider, are off by default. Running version 4.16336.0 or later meets the version requirement, but it doesn't enable the features.

An admin enables them for the organization in two steps, in this order. First, the admin turns on Artifacts. Then the admin turns on Design, Slides, or both. The choice is separate for each, so the administrator could enable only Slides for slide decks, only Design for designs such as wireframes, or the two together.